**`U+` codes in Claude Code on Bedrock, Vertex AI, Foundry and gateways**

Codes beginning with `U+` can appear in Claude Code in place of characters that would otherwise be invisible. Users on Bedrock, Vertex AI, Foundry and gateways began seeing them too with the January 6, 2027 release, version 2.1.361. Setting the variable `CLAUDE_CODE_SHOW_HIDDEN_CHARACTERS` to `0` switches the codes off.